**Hi all! I keep hitting a "disabled by your organization's managed settings (disableSideloadFlags)" error from Claude Code, once in my terminal and once in Xcode. What should I actually do about each?**

`disableSideloadFlags` is a managed setting that your administrator uses to turn off the Claude Code flags that load plugins, agents and servers from arbitrary paths: `--plugin-dir`, `--plugin-url`, `--agents` and `--mcp-config`.

For the terminal case, there are two routes. Load the plugin from an approved marketplace instead of from a path, or ask your administrator to remove the setting.

Xcode has its own request. If the message appears there, whether it names `--mcp-config` or `--plugin-dir`, ask your administrator to allow Xcode's MCP server.